Code that talks to both cloud platforms has to say which workspace a request belongs to in two different places. When the request goes to Claude Models on Google Cloud (Anthropic managed), the workspace is named as part of the base URL. When it goes to Claude Platform on AWS, the workspace travels in a header, and that header is `anthropic-workspace-id`.